Playbook positions, review framework, house style and supervision model are examples of setup questions that each claude-for-legal plugin handles for itself. A different group describes the company and is stored in one common place: its name, industry, what it sells, size, jurisdictions, regulators, risk appetite, escalation names and the practice setting. That place is the shared company profile, `company-profile.md`. The `/cold-start-interview` skill in litigation-legal draws this dividing line and says the company group should not be re-asked if the profile exists.